**Blocking or permitting a request from your server**

After inspecting a transcript, the AI security server in an Inference hooks setup (Claude Enterprise only) has to report its decision to Anthropic. Both decisions travel in an HTTP 200 response with a JSON body. To block:

```json
{"action": "deny", "deny_reason": "This prompt appears to contain customer payment card data, which your organization's policy does not allow.", "reference_id": "scan_01HXPT4R9V"}
```

To permit:

```json
{"action": "allow"}
```

The reason and the identifier can be left out. The field that cannot be omitted, and that tells the two outcomes apart, is `action`.